A customer who unlinks from your live Linked billing app and then can't link again may have hit a pending change. In the Claude Platform OAuth beta, until Anthropic approves an edit to the app's name, logo, homepage, or redirect URIs, relinking is possible only through someone on the **Test users** list. Customers who leave their link alone keep it, and requests billed to them go on working. Adjusting a spend cap during that time falls under the testing cap rules. These limits apply to a change that is awaiting approval.